`user_profile_id`, sent in place of `connection_id` in a revocation request to `auth.claude.com`, ends every connection of your app on that customer's user profile. The Claude API has an equivalent: `POST /v1/user_profiles/{id}/unlink` ends exactly the same set, namely all connections on the profile that belong to the app whose client ID is in `oauth_app_id`. A connection is the record that ties the customer's Claude organization to the profile. Both calls are part of Linked billing in Claude Platform OAuth, currently in beta.